Claude Mythos 5.2, Claude Mythos 5.1 and Claude Mythos 5 carry the status "Active (verified organizations only)". They are current models, but an organization has to be verified to use them. The other current recommended families, Claude Fable, Claude Opus, Claude Sonnet and Claude Haiku, are listed simply as Active and are not marked with that restriction.